A developer building another skill for Anthropic's Claude for Healthcare plugin is already writing bun TypeScript. She needs the text of a PDF and would rather not launch a separate process and parse what it prints.

The plugin's doc-extract skill recommends importing its functions instead of shelling out in that situation:

```ts
import { extract, resolveLit } from "../doc-extract/scripts/extract";
const lit = resolveLit([myRoot]); // also checks myRoot/node_modules/.bin/lit
const text = extract(lit, "/path/to/file.pdf"); // string | null
```

Here `lit` refers to the bin supplied by the liteparse package. `resolveLit` takes a list containing her own root directory and also checks `myRoot/node_modules/.bin/lit`. Its result is passed to `extract` along with the file path. The return type is `string | null`, so her code has to handle a null result as well as text.